**User profiles** are created through the onboarding calls that bring a customer into Enterprise Frontier Safeguards (EFS). On Claude Platform on AWS and Claude Models on Google Cloud (Anthropic managed), a company may want a single user profile to cover its entire application. That choice has an ordering rule: the company asks its Anthropic account team first, at a point when it hasn't yet created any user profiles.